**Q: My Skill is attached to the request. Can I skip the code execution tool? I thought it was an optional extra.**

On the Claude API it is required. Skills (uploaded folders of instructions, scripts, and resources built around `SKILL.md`) run inside the code execution tool's container, so a request that uses a Skill has to turn that tool on. In a Python `client.messages.create` call, add it to `tools`:

```python
tools=[
    {
        "type": "code_execution_20250825",
        "name": "code_execution",
    }
]
```

This goes alongside the `container.skills` list where the Skill itself is attached. Running in that container is what allows a Skill's procedure to do real work, such as running scripts in a terminal.